# Windows questions about Claude Code 2.1.348

The answers below describe Claude Code 2.1.348, dated December 15, 2026, on Windows.

**Does Claude Code protect my home folder from `rm`?**
Partly. The release added a check that refuses an `rm` of your home folder when it is typed directly in a Git Bash command. It has three gaps: an `rm` inside a script, one run through `bash -c`, and one in PowerShell are not caught.

**Bash commands got faster, but `ssh` no longer works with my key. Are the two related?**
They can be. The release improved Bash command speed on some slow PCs, where Git Bash takes over 10 seconds to start. On those machines `ssh` came to need an SSH agent for keys that have a passphrase.

**Why does my `claude -p` job show no warning about a failed managed hook?**
A warning on stderr was added for runs that carry on although a managed hook couldn't run, timed out or returned invalid JSON. Windows limits it to text output in a terminal, so other setups don't show it.

**Why do git reads on my Windows self-hosted runner ask first?**
That came from a breaking change to git reads without workspace trust. They were changed to ask first on Windows, and also for `git ls-remote` and after a prefix like `timeout`. The same change made them fail on a symlinked `.git/index` or `.git/objects` entry.